A team behind a veterinary clinic's intake assistant keeps its model choice, system prompt and tool list in three separate config files. Each engineer pastes them together slightly differently, and nobody can say which combination ran last Tuesday.

Claude Managed Agents has an object for this bundle, called an agent configuration. It holds the model, the system prompt, the tools, the MCP servers and the skills that a session runs. The configuration is reusable, so the clinic's sessions can share one definition. It is also versioned, which gives each revision of the setup its own identity.

The team can work on it visually as well. The Console agent builder is a visual interface in the Claude Console for creating, configuring and testing agents, which suits the engineer who wants to try a prompt change before patients' owners meet it.